**Before and after: a retry script that resent broken requests**

A team used the Message Batches API, which runs Claude API Messages requests asynchronously in bulk, to summarize articles. Their first script collected every `errored` result and resubmitted all of them unchanged. Some requests failed again on each run.

An `errored` result means that no message was created and the request was not billed. It can stem from an invalid request or from an internal server error, among other causes, and the details sit in the result's `error` field in the standard API error shape. The old script never read that field.

The rewrite, using the Anthropic Python SDK, does:

```python
import anthropic

client = anthropic.Anthropic()

for result in client.messages.batches.results("msgbatch_01HkcTjaV5uDC8jWR4ZsDV8d"):
    outcome = result.result
    match outcome.type:
        case "succeeded":
            print(f"keep {result.custom_id}")
        case "errored":
            if outcome.error.error.type == "invalid_request_error":
                print(f"repair {result.custom_id}")
            else:
                print(f"resend {result.custom_id}")
        case "expired":
            print(f"expired {result.custom_id}")
```

Three things changed. First, the script branches on the error type. Since `outcome` is `result.result`, the full path is `result.result.error.error.type`, with `error` appearing twice. An `invalid_request_error` needs a corrected request body before it is sent again, while a server error can be retried as it stands.

Second, each printed line names the request through `result.custom_id`.

Third, the old version had fetched the whole file from the batch's `results_url` in one download. Results can be large, so streaming is the recommended approach, and `client.messages.batches.results` reads the file in memory-efficient chunks and yields one result at a time. For a manual look, the Console also offers the results when the organization's permissions allow it.